**Q: Can I enroll people in Academy from Go, or fetch a single enrollment by ID?**

Neither operation is available on that resource. In the Anthropic Go SDK (anthropic-sdk-go), the beta resource for an organization's Academy enrollments has one method, `List`. It has no method to create, get, update or delete an enrollment. The call sends GET /v1/organizations/academy/enrollments:

```go
var params anthropic.BetaOrganizationAcademyEnrollmentListParams
page, err := client.Beta.Organization.Academy.Enrollments.List(ctx, params)
```

Pass a `context.Context` first and an `anthropic.BetaOrganizationAcademyEnrollmentListParams` value second. The results are a `*pagination.PageCursor[anthropic.BetaAcademyEnrollment]`, which is a page of enrollment records, and an `error`. Note the nesting: `List` belongs to `Academy.Enrollments`, not to `Academy` itself.